# A Letter to a New Teammate: Our MCP Agent on Claude Managed Agents

Welcome aboard. You will maintain an agent on Claude Managed Agents (beta) that calls tools on an MCP server, so here is its Python definition and the reasoning behind it.

```python
agent = client.beta.agents.create(
    name="MCP Agent",
    model="claude-opus-5-6",
    mcp_servers=[
        {"type": "url", "name": "my-tools", "url": "https://my-mcp-server.example.com/sse"},
    ],
    tools=[
        {
            "type": "agent_toolset_20260401",
            "default_config": {"enabled": True, "permission_policy": {"type": "auto"}},
            "configs": [
                {"name": "web_fetch", "enabled": False},
                {"name": "web_search", "enabled": False},
            ],
        },
        {"type": "mcp_toolset", "mcp_server_name": "my-tools"},
    ],
)
```

Notice that `"my-tools"` occurs twice. The first occurrence names the server, and the second, in `mcp_server_name`, ties the toolset to it. If you rename one, rename the other.

You won't find a token in that call, and please don't add one. A server entry is limited to `type`, `name` and `url`. Credentials for the URL sit in a vault, which each session attaches:

```python
session = client.beta.sessions.create(
    agent=agent.id,
    environment_id=environment.id,
    async_tools={"type": "enabled"},
    vault_ids=[vault.id],
)
```

The `agent` argument also accepts `{"type": "agent", "id": agent.id, "version": agent.version}`. A session that needs a mounted file adds `resources` next to the same `agent`, `environment_id` and `async_tools` arguments.

Both web tools are off. Turn `web_fetch` or `web_search` on only for a job that, as described, needs the web.

One behavior tends to surprise people. The `auto` permission policy allows a tool call to pause until someone approves it. If no person is watching the run, our code answers `deny`. A handler that replies `allow` to every paused call is never acceptable, whether someone is watching or not.

Agents are persistent, so run the `agents.create` call during setup and reuse the stored ID; keep it out of the request path.